Keeping the prompt cache intact matters on Claude Fable 5.1, where a cache read costs $0.25 per million tokens against $10 for base input. A long agent session might still need deeper thinking for one hard step and less for the routine turns around it. Adjusting the effort level mid-conversation without invalidating the cache is possible through the Claude Platform feature called per-message effort.